# The Slack Plugin for Claude Cowork: An Overview

The Slack plugin, listed in the claude.com plugin marketplace, provides Slack AI tools for two audiences: users and developers. It offers two things. People can interact with their Slack workspace via the Slack MCP server, and they can use skills to develop Slack apps.

The workspace connection runs through the official Slack MCP server, which links Claude Cowork directly to a team's Slack workspace. The plugin's marketplace listing describes the work that this connection supports. Some of it is reading and analysis: surfacing insights from live conversations, synthesizing channel activity, analyzing discussions and identifying key themes. The rest is writing, in the form of structured updates drafted inside the team's collaboration environment. The listing says that users can do this, and turn Slack context into shared, actionable communication, without leaving their workflow.

The listing also states what role it sees Slack playing once the plugin is in use. It says that the plugin embeds Slack-native search and messaging intelligence, and that by doing so it "transforms Slack into the interactive layer where agent insights become team-visible work." That sentence is the listing's own description of the plugin, and it names search and messaging as the two kinds of intelligence that the plugin embeds.